**My slide says "Claude Fable 5.1: 62.5% on DeepResearch Bench II, see leaderboard for rivals." Anything wrong with it?**

**Answer:** Drop the leaderboard reference. The DeepResearch Bench II scores that Anthropic reports for Claude Platform cost-and-intelligence tradeoffs are not comparable with the benchmark's public leaderboard. Anthropic followed the benchmark's rubric protocol but used Claude Opus 4.6 as the judge, the model that checks each answer against the rubric. The original benchmark uses a different judge, and Anthropic notes that an Anthropic judge may favor the house style.

The 62.5% figure is Claude Fable 5.1 at `high` effort, measured November 3, 2026, as a mean over 44 fully graded tasks. Put it next to the other Claude settings from that measurement, such as Claude Sonnet 5.5 at `high` with 57.2%, and name the judge on the slide.